Elena reviews app permissions for a hotel group. A colleague's tool organizes meeting rooms by site, and its permission list uses the `:master` ending throughout. She wants to know whether any site-related call lacks that form.

None does, according to the granular scopes reference in the Zoom plugin, which sits in Anthropic's `knowledge-work-plugins` repository. A granular scope is the OAuth permission string matched to a Zoom API endpoint. Every endpoint in the Zoom Rooms Location group is listed twice, once with an `:admin` variant of its `zoom_rooms:` scope and once with a `:master` variant. "List Zoom Room locations" shows the pattern:

```
zoom_rooms:read:list_locations:admin
zoom_rooms:read:list_locations:master
```

The same pairing covers adding, deleting and re-parenting locations, along with the structure, settings and profile calls. Elena should not extend it to all of Zoom Rooms, because the Zoom Rooms Tags endpoints are listed with `:admin` only.